After an acquisition, Noor is asked to connect the new subsidiary's Slack workspace to Claude and to stop people from messaging Claude privately. She holds the **Claude Tag Admin** permission, the Enterprise-plan custom-role permission for administering Claude Tag (Claude in Slack) without the Owner role, and assumes both tasks are hers.

Neither is. These actions are Owner-only and sit outside the permission:

* the **Enable Claude Tag in Slack** switch
* the **Allow direct messages** toggle
* the restriction toggle that controls who can use Claude, labeled **Restrict to roles with Claude Tag access** on Enterprise
* pairing or disconnecting workspaces
* channel name patterns and the bundles on them
* the **Channels Claude can search** setting

Noor should ask an Owner of the Claude organization to pair the workspace and turn off **Allow direct messages**. She can still edit workspace and channel settings, such as custom instructions, herself.